**Symptom table: something is still there after you stop an MCP tunnel install**

These entries apply when one install of a Claude Enterprise MCP tunnel is being removed and the name is `mcp-tunnel`. Use the departing install's own cluster context, name and directory.

**The wait times out and `helm uninstall` never runs.** The Helm stop sequence chains the uninstall to the wait:

```bash
kubectl -n mcp-tunnel scale deployment/mcp-tunnel --replicas=0
kubectl -n mcp-tunnel wait --for=delete pod --timeout=330s \
  -l app.kubernetes.io/instance=mcp-tunnel,app.kubernetes.io/component=gateway &&
  helm uninstall mcp-tunnel -n mcp-tunnel
```

Look for a stuck pod with `kubectl -n mcp-tunnel get pods` before you run the commands again.

**The pods are gone but the Argo CD install remains.** On Argo CD, automated sync is turned off first, and `helm uninstall` and the `&&` before it are left out. Finish by deleting this install's Application.

**`kubectl -n mcp-tunnel get pods,secrets` still lists items after the Secrets were deleted.** The list should show nothing from this install. Renewal pods that stay on Argo CD are the one accepted exception.

**A failed setup Job or its pods are listed.** Remove the Job and its objects:

```bash
kubectl delete job,sa,role,rolebinding,netpol -n mcp-tunnel \
  --field-selector metadata.name=mcp-tunnel-setup
```

**An object stays on Argo CD.** Remove its `argocd.argoproj.io/hook-finalizer` finalizer, for example with `kubectl edit`.

**`docker compose ls -a` shows more projects from the same directory.** The stop command on Docker Compose is `docker compose stop tunnel-client && docker compose down`, run in the deployment directory. Repeat it for each extra project with `-p <name>` after both uses of `docker compose`.

**A daily renewal is still scheduled on the Docker Compose host.** Take this install's renewal off the host's schedule.